Text a user enters in Cowork **Global instructions**, or under **Instructions for Claude** in Personal preferences, belongs to the account and carries across every organization the user is in. Anthropic's key encrypts it. User account data such as device names, profile pictures, email addresses and names gets the same treatment. This holds even when a Claude Enterprise organization has set up a customer-managed encryption key (CMEK).